# Code review: an export form in a Claude Code mod

The pane below, from a JavaScript mod for Claude Code, asks for a multi-line note and an export format.

```javascript
const noop = () => {}
let picked = 'md'
let wantsHtml = false

Box({
  flexDirection: 'column',
  children: [
    Input({ key: 'note', label: 'Note', placeholder: 'Write a note', onSubmit: noop }),
    Select({
      key: 'format',
      label: 'Format',
      value: picked,
      options: [
        { value: 'md', label: 'Markdown' },
        { value: 'html', label: 'HTML' },
      ],
      onSelect: (value) => {
        wantsHtml = value === 'HTML'
      },
    }),
  ],
})
```

**The note field holds one line.** An `Input` is a single-line text field unless told otherwise. Add `rows: 4`, or any value of 2 or more. That takes effect in the terminal and the Desktop app on Claude Code v2.1.301 or later. Older versions and the VS Code extension still give one line.

**Nothing happens on Enter.** `Input` runs `onSubmit` when the user presses Enter, and `noop` is an empty stand-in. Write the real callback. After `rows` is added, it gets the complete note with the lines joined by `\n`, and an `onInput` callback gets the text in that same form.

**The comparison never matches.** `Select` passes `onSelect` the picked option's `value`, so the argument is `'html'`, while `'HTML'` is only the label on screen.

**The choice isn't stored.** The `value` prop reads `picked`, which the callback never updates. The corrected handler fixes both problems:

```javascript
onSelect: (value) => {
  picked = value
  wantsHtml = value === 'html'
},
```